Three periods are available for a spend limit in the beta Spend Limits API of the Claude API. A limit's period can be the day, written `"daily"`, the week, written `"weekly"`, or the month, written `"monthly"`. The type that holds this choice of three strings is named `BetaSpendLimitPeriod`.

```
"daily"
"weekly"
"monthly"
```